**Vision: image input for Claude**

Vision, also labeled "Vision (images)", is Claude's ability to read and analyze images that a developer sends to it. It belongs to the group of Claude Platform features that work across the platform's APIs, rather than to the features specific to the Messages API or to Managed Agents. Where exactly Vision can be used is stated on the Vision feature page.